**Seeing which meetings are on the calendar**

A sales coach named Ingrid asks her company's developer for a list of the meetings that have been booked, so she can plan which ones to follow. The developer expects a whole family of calls and wants to know where to begin.

There is only one. The ScheduleMeetings tag, one of six endpoint groups in the Zoom Revenue Accelerator API, contains a single operation, which lists scheduled meetings:

```
GET https://api.zoom.us/v2/zra/scheduled
```

Its operation ID, the name in Zoom's OpenAPI document, is `Listallscheduledmeetings`, with a capital L and the rest in lowercase. The tag has no deprecated `/iq/` version and no POST, PATCH or DELETE operation. This entry comes from the Revenue Accelerator reference in the Zoom plugin of `anthropics/knowledge-work-plugins`, which says to check API Hub for the exact scopes before implementation.